**Decision guide: does the Nuvemshop Sales & CRO Skills - Automations.app plugin cover your question?**

The Claude marketplace lists a plugin called Nuvemshop Sales & CRO Skills - Automations.app. A few checks against its listed description show whether a given task falls within its stated scope.

**Is the work on Nuvemshop?** The plugin's skills are described as being for Nuvemshop, an e-commerce platform, so that is the first condition to confirm.

**Is English suitable?** The package holds 10 skills, and the listing describes them as English skills.

**Is the topic among those named?** The listed subjects can be sorted by the kind of question being asked:

- For questions about payment and checkout, the skills cover mobile checkout, installments and Pix, a Brazilian instant payment method.
- For questions about delivery, they cover Brazilian shipping by CEP, the Brazilian postal code.
- For questions about products and how they are listed, they cover product variants and Shopping feeds.
- For questions about promotions and shopper follow-up, they cover coupon profitability, popup opt-ins and cart recovery.
- For questions about measurement, they cover GA4, which is Google Analytics 4.

A merchant asking whether a coupon is profitable, or how to handle shipping by CEP, is asking about a subject that the plugin names directly.

**Is Poptin involved?** The plugin also offers guidance on Poptin, and its listing marks that guidance as optional.